**Q: Is it safe to retry a denial of a spend limit increase request if I never saw the response?**

Yes. The deny endpoint in the Claude Enterprise Admin API (public beta, for Enterprise organizations with usage credits enabled) is idempotent on `denied`, meaning that repeating the call on a denied request succeeds. If your first `POST /v1/organizations/spend_limit_increase_requests/{spend_limit_increase_request_id}/deny` went through, the second one returns 200 with the existing resource.

This holds only for requests that are already denied. A request that has been approved is rejected with a 400 instead. The approve endpoint also behaves differently: calling it on any resolved request returns 400, so don't apply the same retry assumption to approvals.